A sales-enablement team's release pipeline uploaded a new build of its account research add-on for Claude, yet the reps still get the old one. The developer wonders whether the upload was lost.

The plugin object from the Plugins API (Claude Enterprise organizations only) settles this, because it reports the stored and served versions separately. `latest_version_id` names the newest version stored, and `served_version_id` names the version members are served. Listing with `GET /v1/organizations/plugins` shows these fields, among others:

```json
{
  "name": "sales-toolkit",
  "served_version_id": "pluginver_01Km7tL4pR9xF5sU2zV3jP6q",
  "served_version_pinned": true,
  "latest_version_id": "pluginver_01Jd5sK2nQ8wE4rT6yU1iO3p"
}
```

The two IDs differ and `served_version_pinned` is `true`, so the plugin is pinned to an earlier version. The newer version is stored but not served. Choosing the served version is a separate call, `POST /v1/organizations/plugins/{plugin_id}`, which takes a key with the `write:plugins` scope.